JAKALA's hybrid agent model, in which Claude-based agents analyze account data and a human pod reviews, approves and executes their proposed actions, drew a comment from one of the company's luxury-cruise clients. Anthropic's case study of JAKALA, a Milan-headquartered data and AI company that counts cruise among the sectors it serves, quotes that account describing the new dynamic as "the feeling that our agency suddenly has the same operational tempo as our revenue management team."